A skill in Claude Code, a folder whose `SKILL.md` file holds a procedure and the description that triggers it, fits any procedure a team repeats. Verifying finished work is one case. A release checklist, a migration recipe and a pre-PR check are others with the same shape. The rule of thumb is simple: once the same multi-step instruction has been typed twice, it should become a skill.